An administrator who moves a Claude Desktop setting from a plist or registry deployment to a local JSON file or bootstrap remote configuration cannot assume that the name carries over. `organizationHelpContact` in MDM (mobile device management) form becomes `helpContact` inside an `appearance` object in JSON, while `defaultModel` keeps its name but nests under `models`. To find both forms of a key, and to learn which release introduced it, look in the Claude Desktop configuration changelog, which has one section per release.

```json
{
  "models": {
    "defaultModel": "<string>"
  }
}
```